The Claude Compliance API provides conversation content as one of its two types of data, the other being activity events. This content comes from Claude Enterprise and includes chats, uploaded files and projects. Anthropic's stated purpose for it is that admin teams can apply to Claude the same security, monitoring and DLP (data loss prevention) policies that they already use for other workplace applications.